**`spellcheck` precedence in Claude Code**

The `spellcheck` setting, which controls typo underlining in Claude Code's prompt input, can appear in managed settings, in a file passed to `--settings`, and in user settings. When several of these define it, Claude Code uses exactly one, preferring managed settings, then `--settings`, then user settings. Fields from two places are never merged. A `language` in your user settings, for example, does nothing once `--settings` supplies its own `spellcheck`.